# The Installed tab of the Claude Code `/plugin` panel

A Claude Code plugin adds skills, agents, hooks, and MCP servers to Claude Code. Once plugins are on your machine, the **Installed** tab of the `/plugin` panel is where you look after them: it lists each one with actions to enable, disable, update, or uninstall it.

Two routes lead there from a Claude Code session. You can run `/plugin` and press **Tab**, or you can run `/plugin enable`, `/plugin disable`, or `/plugin uninstall`, each of which opens the panel so you make that change in it.

## Working with the list

| Input | Effect |
|---|---|
| Typing | Filters by name or description |
| **Space** | Enables or disables the selected plugin |
| **f** | Favorites the selected plugin |
| **Enter** | Opens the plugin's details |

Disabled plugins are gathered under a collapsed header at the bottom of the list. Favorites are the exception and are not grouped there when disabled.

## The details menu

Opening a plugin shows **Disable plugin** or **Enable plugin**, along with **Update now** and **Uninstall**. Plugins that take settings get up to two more items, whose names are easy to confuse:

- **Configure options** appears when the plugin's manifest declares `userConfig` options you can change. Selecting it opens the dialog for those options.
- **Configure** appears when a marketplace plugin includes a bundled MCP server. It sets that server's own `user_config` settings.

The two items are not alternatives. A marketplace plugin that declares changeable `userConfig` options and also bundles an MCP server can show both.